**Q: I assumed that when StockPilot's demand forecast is shaky, the reorder-policy skill has Claude place the order anyway and attach a warning. Is that how it works?**

No. The skill's confidence guard blocks the automatic order. In Anthropic's StockPilot workshop (`anthropics/cwc-workshops`), if a forecast was obtained and `confidence < 0.6`, Claude is told not to place a purchase order automatically. It has two things to do instead. First, it writes an escalation to `/mnt/user/sinks/outbox.jsonl` using the notify-templates skill's escalation template, including the `flags` from the forecast. Second, its final answer states the recommended quantity, says that human review is required, and gives the reason. The guard applies only when a forecast was obtained.